`client.beta.deployments.archive` in the Python and TypeScript SDKs corresponds to ArchiveDeployment in Claude Managed Agents (beta):

```
POST /v1/deployments/{deployment_id}/archive
```

Archiving a scheduled deployment (an agent run on a recurring cron schedule) stops its schedule and makes the deployment immutable. The state is terminal. Pausing differs on exactly this point, since a paused deployment can be resumed later.